**A tool call that ends in an error only for large outputs**

Picture an agent on self-hosted Claude Managed Agents that calls the same search tool twice. The narrow search comes back with data, but for the very broad search the model sees an error and no result. One cause that fits this pattern is the size of the reply from the Model Context Protocol (MCP) server that provides the tool. The self-hosted server refuses MCP responses over 8 MiB, and an error is what the model reads when that refusal happens.